**Q: When defining an agent with `AgentDefinition` in Python, can I give it its own skills or MCP servers, or cap its turns? Which version do I need?**

Fields for these were added to `AgentDefinition` across two releases of the Claude Agent SDK for Python. Version 0.1.49 added `skills`, `memory` and `mcpServers`. Version 0.1.51 followed with `disallowedTools`, `maxTurns` and `initialPrompt`.

Skills and MCP servers on an agent definition therefore need 0.1.49 or later, while `maxTurns` needs 0.1.51 or later, the first version with all six fields. Watch the spelling: even in the Python SDK, the multi-word names are camelCase, as in `mcpServers` and `maxTurns`.